**Served-version changes cancel any wait**

`POST /v1/organizations/plugins/{plugin_id}`, the Claude Enterprise Plugins API endpoint that chooses which version of an organization-owned plugin members are served, cancels any wait when it succeeds. A wait here refers to a version that was waiting for its content scan. Cancelling does not remove that version: it stays stored with the plugin. After the cancellation, the version is served only if someone chooses it.